`structuredContent` is an optional field of `CallToolResult`, the object a server returns for `tools/call` in Model Context Protocol (MCP) version 2026-07-28. It represents the structured result of the tool call. Its value can be any JSON value: an object, array, string, number, boolean or null. If the tool defines an `outputSchema`, the value conforms to that schema.